**I like to know what I'm adding before I add a plugin to Claude. As far as I can tell, Superpass has just two parts. Have I got that right?**

That is correct. The Superpass plugin in the Claude marketplace, which covers where the chip is in a passport or ID card and how to read it with an iPhone, includes two components. The first is named Superpass and connects to mcp.superpass.me. The second is named superpass-passport, and it answers where the chip sits in a passport or ID card and how to hold an iPhone to read it, based on Superpass's research. Those two entries make up the plugin's "What's included" list.